On Monday morning, help-desk tickets arrive at a media company: the mode in which Claude decides for itself what needs approval has disappeared. On Friday, an administrator had pushed an edit to the organization's rules for it.

The likely cause is the `autoModeRules` key of Claude Desktop on 3P (third-party mode, since version 6.28899.2). A malformed value, such as one with an unknown member, turns Auto mode off on the user's device until the value is corrected. Friday's edit contained:

```json
{
  "hardDeny": ["$defaults", "Deleting archive footage"]
}
```

`hardDeny` is not a member of the object. The five members are `allow`, `soft_deny`, `hard_deny`, `environment` and `classifyAllShell`. The fix is to rename it and redeploy:

```json
{
  "hard_deny": ["$defaults", "Deleting archive footage"]
}
```

Auto mode stays off on each affected device until the value is corrected.